Catching the failures that the `anthropic` Ruby gem raises on its own behalf takes a single `rescue`, with intentional exceptions to know about. Passing a bad argument or an invalid combination of options to a public entry point produces `ArgumentError`, and a resource unavailable on a platform client produces `NotImplementedError`; that clause catches neither. The SDK's own error types share an ancestor found in `lib/anthropic/errors.rb`, named `Anthropic::Errors::Error`.